The `/standup` skill is part of the Engineering plugin in Anthropic's knowledge-work-plugins repository on GitHub, where it is defined in the file `engineering/skills/standup/SKILL.md`. Its job is to generate a standup update, the short status report an engineer gives the team each day. It does this by pulling together the user's recent activity across their tools. The Engineering plugin was designed primarily for Cowork, Anthropic's agentic desktop application, and it also works in Claude Code.